Writing clearly and directly, being specific, structuring a prompt with XML tags and providing examples are four ways of writing prompts for Claude that each get their own lesson on Claude Academy. Within the course "Claude with Google Cloud's Vertex AI", they are grouped between the modules on prompt evaluation and tool use, under the module title Prompt engineering techniques.